Letting a user turn on several features at once, for example both Monitoring and Backups, requires a question that accepts more than one answer. A Claude Code slash command gets this from the AskUserQuestion tool by setting `multiSelect: true` on that question; `multiSelect: false` keeps it to one selection. The basic setup template in Anthropic's plugin-dev command-development skill writes such a question this way:

```markdown
- header: "Features"
- question: "Which features do you want to enable?"
- multiSelect: true
- options:
  - Auto-scaling (Automatic resource scaling)
  - Monitoring (Health checks and metrics)
  - CI/CD (Automated deployment pipeline)
  - Backups (Automated database backups)
```